Losing or limiting an entire organization's standing because of what one developer sent is a real possibility for a business that resells Claude API access. All the developers' calls, passed along through a gateway for example, reach Anthropic as the reseller's own requests, so a restriction or ban can fall on the business as a whole. Giving each developer a separate ID that accompanies their requests lets Anthropic tell them apart. On the Claude API, that mechanism is the user profile.